A local script that authenticates to Claude Platform on AWS with a key, without SigV4 signing, has two ways to hand that key to the SDK. It can be given at client creation: Rust uses `Auth::ApiKey`, C# uses `AwsClientOptions.ApiKey`, Java calls `.apiKey()`, Go sets `APIKey`, TypeScript and PHP take `apiKey`, and Python takes `api_key`. It can also be placed in the environment, shown here with a placeholder value:

```bash
export ANTHROPIC_AWS_API_KEY='YOUR_API_KEY'
```

The variable to set for that second route is `ANTHROPIC_AWS_API_KEY`.